Claude Code's login wizard for Google Cloud's Agent Platform (formerly Vertex AI) asks the user to choose how to authenticate to Google Cloud. It presents three options:

* Application Default Credentials from `gcloud`, the Google Cloud SDK tool
* A service account key file
* Credentials already present in the user's environment

The wizard is reached from the login prompt through **3rd-party platform**, then **Google Vertex AI**.